All of a small trading firm's crypto sits in one catch-all ledger account, and its part-time accountant also prefers to see realized profits and losses on a single line. The account gap analysis in the TRES Finance plugin's tres-erp-rule-suggestions skill, which compares the chart of accounts with what the rule engine needs, addresses both points. If only a generic "Inventory Asset" account exists, the skill tells Claude to recommend creating per-asset or per-wallet accounts for significant assets or wallets, since inventory accounts are per asset in `by_asset` mode and per wallet in `by_wallet` mode. On gains and losses, the skill lists a gain account and a loss account but notes that some organizations prefer a single combined Realized Gain/Loss account, so Claude asks. The accountant can state her preference for the combined account at that point.